A bakery chain's demand-forecasting script runs on a server, while a seasonal intern experiments with prompts on a laptop. The admin wants the intern's access to end with the internship and the server's access to survive staff turnover.

Two key types added to the Claude Console on August 27, 2026 match these cases. Each is tied to an account and carries that account's permissions. A personal key acts as the person who holds it and stops working when that person leaves the organization, which suits the intern. A service account key acts as a service account and stops working when that service account is archived, which suits the forecasting script. Archiving that account would therefore stop the script's calls.

Workspace API keys remained supported as a legacy option, so keys of that type already in use are still accepted.